**Handing verified claims back to the MCP Python SDK**

After a JWT passes verification, a Model Context Protocol (MCP) server in Python reports what the token says: the client, the scopes, the expiry, and the subject. The `exp` claim becomes the integer `expires_at`, `sub` becomes `subject`, a string `scope` claim is split into a list, and `azp` stands in when `client_id` is absent. The raw token, the full claims, and the server URL as `resource` are included too. These values form the SDK's `AccessToken`.

```python
scope = claims.get("scope")  # claims comes from jwt.decode

return AccessToken(
    token=token,
    client_id=claims.get("client_id") or claims.get("azp") or "",
    scopes=scope.split() if isinstance(scope, str) else [],
    expires_at=int(claims["exp"]),
    resource="http://localhost:3000/mcp",
    subject=claims.get("sub"),
    claims=claims,
)
```